# Questions from Claude users who receive skills from colleagues

These answers apply to members of Claude Team and Enterprise organizations who get skills or plugins built by someone else.

**A coworker shared a skill with me. Is it already active?**
No. A shared skill or plugin stays off until you choose to enable it. You'll find it under **Shared with you** in your skills list.

**Can I tweak its instructions?**
You can enable it and use it, but shared items are view-only, so you can't edit their contents.

**How do I get the latest version of a shared skill?**
Nothing is required of you. When the skill's owner saves a new version, you and everyone else it is shared with receive the update automatically at next use.

**Do items from the organization library update the same way?**
Not when your organization reviews submissions. For a published skill or plugin, users stay on the currently approved version until a new version is approved. After that approval, everyone who uses the item gets the update automatically.

**Can I lose access to something shared with me?**
Yes. The skill's owner can revoke your access whenever they like, and access is removed automatically if you leave the organization.

**My organization has the HIPAA configuration applied to Claude Code (local mode) and Cowork (local mode). Will my skills work there?**
Only after an Owner turns on the **Skills** setting, which that configuration switches off. Once it is on, the skills you turn on in Claude are also available in your Cowork and Code tab sessions. Keep in mind that skills are not covered under your organization's BAA.